The Multi-Client Pattern (Two Modules, Two Ports) is an example in the rivet-sdk skill of the Zoom plugin, which sits in the partner-built folder of Anthropic's knowledge-work-plugins repository on GitHub. It is meant for combining chatbot command handling with Team Chat API lookups in one Zoom Rivet app. The subtitle describes its shape: two modules, `@zoom/rivet/chatbot` and `@zoom/rivet/teamchat`, each supply a client, and each client is given a port of its own.